A veterinary clinic's PHP appointment assistant has a hand-built routine that inspects each reply from `claude-opus-5-6`, calls the matching calendar function, packages the output and sends another request. Every new tool makes it longer. The tool runner in Claude's PHP SDK, a beta feature, does that work itself. It is an iterable that yields Claude's messages. On each pass it looks for a tool use request, runs the tool if there is one, returns the result to Claude automatically and yields the next message. With `$findSlot` and `$bookVisit` defined as `BetaRunnableTool` objects, the clinic's code shrinks to a loop:

```php
$runner = $client->beta->messages->toolRunner(
    maxTokens: 1024,
    messages: [['role' => 'user', 'content' => 'Book a checkup for my cat on Friday.']],
    model: Model::CLAUDE_OPUS_5_6,
    tools: [$findSlot, $bookVisit],
);

foreach ($runner as $message) {
    // read $message->content here
}
```

For human-in-the-loop approval, custom logging or conditional execution, the manual loop is the better fit.